Over 169M patents across over 60 patent jurisdictions is the coverage claimed for the patent corpus held by Clerq. The figures come from the listing for Clerq MCP, a plugin in the Claude marketplace on claude.com that gives large language models semantic patent retrieval and analysis capabilities.